**How do I turn off batches and file uploads for one workspace on Claude Platform on AWS, but keep normal Messages calls?**

Write an AWS IAM Deny statement covering two actions, `aws-external-anthropic:CreateBatchInference` and `aws-external-anthropic:CreateFile`, and set its `Resource` to the ARN of that workspace. Workspace ARNs have this form:

```text
arn:aws:aws-external-anthropic:{region}:{account-id}:workspace/{workspace-id}
```

`CreateBatchInference` authorizes `POST /v1/messages/batches`, and `CreateFile` authorizes `POST /v1/files`, so denying them stops batch submission and file upload on that workspace. Synchronous inference stays available because `POST /v1/messages` maps to a separate action, `CreateInference`, which this Deny statement doesn't name. The principal still needs an Allow policy that grants `CreateInference`.